Which SDK release does a C# project need so that its Claude API requests use API version `2026-10-21`? Updating within an older major version won't get there, because the API version is tied to the major version of the SDK. The first release of the Anthropic C# SDK to use `2026-10-21` was version 13.0.0, so a project on a lower major version of the `Anthropic` NuGet package moves to that API version by upgrading to 13.0.0.